The `Active matter:` line, under `## Matter workspaces` in the practice-level CLAUDE.md, is the single source of truth for which matter is active in Anthropic's privacy-legal plugin (claude-for-legal repository). No separate state file exists. The matter-workspace skill's `switch <slug>` subcommand edits the line to name the chosen matter, and its `none` subcommand resets it, giving these two forms:

```
Active matter: <slug>
Active matter: none — practice-level context only
```